Half of Ingrid's game studio works on Windows and the other half on Macs. Her Claude Code slash command already stores the operating system in a `PLATFORM` variable, but it still joins folder names and throws away unwanted output in the same way on every machine.

The platform-aware example in the marketplace-considerations reference, part of the command-development skill in the plugin-dev plugin (anthropics/claude-plugins-official), adjusts behavior once detection is done. It sets two variables, one for the path separator and one for the null device:

```
if [ "$PLATFORM" = "Windows" ]; then
  # Windows-specific handling
  PATH_SEP="\\"
  NULL_DEVICE="NUL"
else
  # Unix-like handling
  PATH_SEP="/"
  NULL_DEVICE="/dev/null"
fi
```

Windows receives `PATH_SEP="\\"` and `NULL_DEVICE="NUL"`. The `else` branch is the Unix-like handling, with `PATH_SEP="/"` and `NULL_DEVICE="/dev/null"`. The platform-appropriate implementation follows this block, so Ingrid's later steps can read the variables instead of fixed values.